**Q: My backend is written in .NET and I was looking at the CMO Studio plugin in the Claude marketplace. I assumed it only hosts JavaScript and Python apps. Is that right?**

No. According to its Claude marketplace listing, CMO Studio's hosting supports four kinds of project: Node.js, Python, .NET and static. A .NET backend is therefore among the types the listing names, alongside the Node.js and Python apps you had in mind. CMO Studio is a plugin for putting apps online from Claude Code, Cursor or any AI agent, and the listing places this hosting next to Postgres databases, file storage and transactional email, all offered in one place.